**I'm new to the TRES Finance plugin for Claude Code. When I ask it to match a payment, does it matter whether I start with the transaction or the invoice?**

It changes how suggestions are found. Step 3 of the plugin's tres-invoice-bill-matching skill, which closes ERP invoices and bills against blockchain transactions in the TRES ledger, fetches whichever object you already know and produces ranked match suggestions from it. Branch A runs when you have a transaction hash. Branch B runs when you have an invoice or bill ID or number. If you provide both a hash and an invoice/bill ID, the skill tells Claude to skip ahead to Step 5, where the payment account and fiat alignment are configured, because the match is already determined.